# Design note: how task budget model coverage narrows across platforms

A service that routes Messages API traffic to several platforms needs a per-platform allowlist before it attaches a task budget, the beta setting that gives Claude an advisory token allowance for an agentic loop. The lists are easiest to remember as subtractions from the widest one.

**Claude API, 15 models.** The Fable models are Claude Fable 5.2, Claude Fable 5.1 and Claude Fable 5. The Mythos models are Claude Mythos 5.2, Claude Mythos 5.1, Claude Mythos 5 and Claude Mythos Preview. The Opus models are Claude Opus 5.6, Claude Opus 5.5, Claude Opus 5, Claude Opus 4.8 and Claude Opus 4.7. Claude Sonnet 5.6, Claude Sonnet 5.5 and Claude Haiku 5.5 complete the set.

**Claude Models on Google Cloud (Anthropic managed and Google managed) and Microsoft Foundry (hosted on Anthropic), 14 models.** Remove Claude Mythos Preview, which is listed for task budgets on no platform other than the Claude API. Everything else carries over.

**Claude Platform on AWS, 11 models.** Remove all four Mythos models from the Claude API list. The three Fable models, five Opus models, two Sonnet models and Claude Haiku 5.5 remain.

**Microsoft Foundry (hosted on Azure), 6 models.** Remove the Fable and Mythos families, then Claude Opus 5.6 and Claude Opus 4.7. That leaves Claude Opus 5.5, Claude Opus 5, Claude Opus 4.8, Claude Sonnet 5.6, Claude Sonnet 5.5 and Claude Haiku 5.5.

The router should key its allowlist on platform and hosting option together, because the two Foundry options differ.